**Same filesystem, different memory of the conversation**

A reviewer and a test writer working in one Claude Managed Agents (beta) session operate on the same filesystem, inside the same sandbox, with the same vault credentials as the agent that delegated to them. What they don't hold in common is conversation history: each keeps a separate one, on a separate event stream. That per-agent, context-isolated stream is called a session thread.